**Picking between two Google-sounding packages**

A museum's audio-guide team needs exhibit scripts drafted by Claude. Their IT group says access runs through Google Cloud, in the version that Google operates. Browsing npm, the developer reaches for the package with "google-cloud" in its name, which seems the obvious match.

It is the wrong one for this setup. The offering is Claude Models on Google Cloud (Google managed), and its TypeScript package carries the name "vertex":

```bash
npm install @anthropic-ai/vertex-sdk
```

This package provides the `AnthropicVertex` client, which is how the Anthropic TypeScript SDK supports the Google managed platform.

The package he first noticed, `@anthropic-ai/google-cloud-sdk`, serves a different offering, Claude Models on Google Cloud (Anthropic managed), through the beta `AnthropicGoogleCloud` client. Since Google manages the museum's access, the script generator uses `AnthropicVertex`.